**Q:** No betas, just a plain call to Claude from Java: pick a model, send a request, check why the reply stopped. Imports?

**A:** All four types you need come from `com.anthropic.models.messages`, the package where the Claude API Java SDK keeps its non-beta request and response types:

```java
import com.anthropic.models.messages.Message;
import com.anthropic.models.messages.MessageCreateParams;
import com.anthropic.models.messages.Model;
import com.anthropic.models.messages.StopReason;
```

The classes whose names start with `StructuredMessage` are in that package as well. These types go with `client.messages()`. Watch the auto-import for `MessageCreateParams`, because `com.anthropic.models.beta.messages` defines a class with the same name, and that one is meant for `client.beta().messages()`.